**Q: How do I force JSON out of Claude 4.6 and later without starting the assistant's reply for it?**

Start by asking. Prefill, the practice of supplying a partial assistant message that Claude continues, was a common way to lock in JSON or YAML, but Claude 4.6 and later models and Claude Mythos Preview reject it on the last assistant turn with a 400 error. Describe your output structure in the prompt and tell Claude to conform to it. These newer models can reliably match complex schemas when instructed, particularly if your code retries a response that misses.

The Claude API also has structured outputs, a feature built specifically to make Claude's responses follow a schema you provide. It is the purpose-built replacement for format-forcing prefills.